**Recognizing an incomplete eval run in a report**

Before sharing an eval hill-climbing report from the claude-api skill, it helps to know how an unfinished round looks. In the lite report the clue is easy to miss: the variant simply lists fewer cases, for instance 31 where a complete round has 50, and nothing flags it. The full viewer is explicit and marks the run as partial with an `N/M cases` badge. In both situations the scores cover only the cases finished so far, so neither version should be published.